AWS's own documentation holds the setup instructions for memory stores on Amazon Bedrock. Memory stores are the part of Claude Managed Agents that lets an agent retain information after a session ends, and Bedrock offers them in beta for all models. What gets set up is specific to Bedrock: store requests use the `managed-agents-2026-04-01` beta header rather than `agent-memory-2026-07-22`, and the agent accesses a store through memory tools run by the service instead of a directory mounted in the sandbox.